The owner of a market-research bot notices that input charges climb with each step of a long investigation, even when the tools return only a line or two. The bot uses the Claude API with thinking, the feature that lets Claude reason before answering, and calls several tools per question.

Part of that growth is Claude's earlier reasoning. All the requests of a tool loop form one assistant turn, and thinking from earlier requests of the turn stays in the context on every model and is billed as input on the later ones. A cost forecast should include it for each following request of the turn.

Stripping the blocks to save money has consequences. Dropping all of them makes Claude lose that reasoning, even when no error appears, and dropping only some blocks of a run returns a 400 error. The bot should return the assistant message unchanged.